**Q: I'm doing the Agent SDK Workshop on a Windows laptop. All the commands I see start with `./workshop`. Do I type something different, and are there separate scripts for each exercise that I should hunt down?**

There is just one command to learn. In the Agent SDK Workshop for the Claude Agent SDK for Python, `./workshop` is the single entry point for everything: checking the setup, running the demo, listing and running breakouts, and resetting memory. On Windows, you prefix the command with `python`:

```bash
python workshop check
```

The same prefix applies to the other subcommands, so `./workshop demo` becomes `python workshop demo` on your laptop.